SEP-2577 (created 2026-04-14) gave Roots, Sampling and Logging in the Model Context Protocol (MCP) a deprecation window and did not remove them at once. The proposal acknowledged that adoption was low but noted that the features were still in use. It held that immediate removal would cause unnecessary churn and disruption for users, for client and server owners, and for SDK builders, whereas a window would let the ecosystem migrate at its own pace.